**Q: What counts as a "primary source" for the competitive-brief skill?**

In the competitive-brief skill of Anthropic's Marketing plugin (knowledge-work-plugins repository), a primary source is one that comes directly from the competitor. Seven are listed: the website, the blog and resource center, social media profiles, product demos and free trials, webinars and events, press releases and the newsroom, and job postings. Each serves a purpose. Demos and free trials show UX, features and the onboarding experience. The blog shows content themes, publishing frequency and depth, while webinars and events show topics, speakers and audience engagement. Material from third parties falls under a separate category, secondary sources.